**Q: Command to start the commerce-agents storefront MCP server? Address and env vars too.**

The storefront-mcp-server in anthropics/commerce-agents, the MCP server that a hosted shopping agent on Managed Agents calls, starts with:

```bash
python shopping-agent/managed-agents/storefront-mcp-server/storefront_mcp_server.py   # 127.0.0.1:8200/mcp
```

It listens at `127.0.0.1:8200/mcp`. The environment variables that it reads are `STOREFRONT_MCP_HOST`, `STOREFRONT_MCP_PORT`, `STOREFRONT_MCP_USER_ID`, `STOREFRONT_MCP_SESSION_ID` and `STOREFRONT_MCP_MEMORY_FILE`. Of these, `STOREFRONT_MCP_USER_ID` names the single customer that the reference server acts for. Any host other than loopback is refused unless `STOREFRONT_MCP_UNSAFE_ALLOW_NO_AUTH=1` is also set, which states that your authenticating gateway is in front of the server.